Harm to the person from a leak, possible discrimination (including accidental discrimination), user surprise at the processing, and whether an opt-out exists or ought to exist are four things to learn from a product team before a Privacy Impact Assessment is written. These four questions make up the "What could go wrong" portion of the intake in pia-generation, a skill in the privacy-legal plugin that Anthropic publishes in its claude-for-legal repository on GitHub.